Upgrading a Claude plan takes effect on limits immediately, so someone who has run out of usage gets the new plan's limits right away. Waiting for the reset is the other option. Both choices apply on paid plans when a person reaches the allowance that renews every five hours, called the session limit (which verified Ultra accounts don't have), or the one that renews once a week, called the weekly limit.